**Every organization webhooks call I make to the Claude Admin API returns 404. We use customer-owned storage, so I assumed we had access already?**

Customer-owned storage alone doesn't give you access. Organization webhooks (beta on the Claude API, header `webhooks-2026-10-07`) must be turned on for your organization, and requests return a `404` otherwise. Check these cases in order, because the first one that fits applies:

1. Your organization has HIPAA readiness enabled: it can't use organization webhooks.
2. Your organization can use customer-managed encryption keys: it has organization webhooks.
3. Any other organization, including one with only customer-owned storage: contact your Anthropic account team to request access.

If customer-owned storage is all you have and the first case doesn't apply, the account team is your next step.